Agent identity in self-hosted Claude Managed Agents has a rollout order. The feature has your server send a signed, short-lived token naming the agent with that agent's MCP calls. The receiver, meaning the MCP server or gateway, should be configured to accept an agent's tokens first. Only after that should the agent start to send them, because the reverse order can make the agent's calls fail.